The Canvas API, the Zoom Video SDK path in which the SDK renders to a Windows window, is marked "No" on four rows of the comparison table in the partner-built Zoom plugin (Anthropic's knowledge-work-plugins repository): frame access, custom effects, AI processing and recording. The Raw Data Pipe, in which the app receives frames and renders them itself, is marked "Yes" on all four rows, and its frame access comes in the YUV420 format.